Callum, a freelance bookkeeper who scripts his own reports, leaves Claude Code running as a background session on his Mac to process spreadsheets in `~/Downloads`. His terminal can open those files, yet Claude's reads fail with `Operation not permitted`.

The difference lies in which process holds the access. In Claude Code background sessions on macOS, the session host requests access to protected folders separately from the terminal. It does so when Claude needs to read or write files there. Protected folders include `~/Desktop`, `~/Documents`, and `~/Downloads`.

Callum's terminal having access to `~/Downloads` is therefore a separate matter from the background session having it. When reads in one of these folders fail with `Operation not permitted`, the remedy is to grant folder access to background sessions.